**`/rename [name]` in Claude Code**

`/rename` changes the name of the current Claude Code session and displays that name on the prompt bar. The argument is optional. If you supply a name, the session takes it:

```
/rename auth-refactor
```

If you leave it out, Claude Code auto-generates a name from the conversation history. The command also works in non-interactive mode (`-p`).